# Worked example: approving a tool call from a Hardware Buddy device

Suppose a small device is connected to the Claude desktop app through the Hardware Buddy BLE Protocol, described in the anthropics/claude-desktop-buddy repository, and one session needs permission to run a command.

**Step 1: assemble the line.** Messages are UTF-8 JSON objects, one per line, and a line may span several packets. The firmware appends incoming bytes to a buffer and parses once it sees `\n`. The result is a heartbeat snapshot, the app's summary of its current state, shown here spread over several lines for reading:

```json
{
  "total": 3,
  "running": 1,
  "waiting": 1,
  "msg": "approve: Bash",
  "entries": ["10:42 git push", "10:41 yarn test", "10:39 reading file..."],
  "tokens": 184502,
  "tokens_today": 31200,
  "prompt": {
    "id": "req_abc123",
    "tool": "Bash",
    "hint": "rm -rf /tmp/foo"
  }
}
```

**Step 2: read the state.** There are three sessions in all (`total`). One is actively generating (`running`), and one is blocked on a permission prompt (`waiting`). The `msg` string is a one-line summary meant for a small display, while `entries` lists a few recent transcript lines with the newest first.

**Step 3: notice the prompt.** The `prompt` object appears only when a permission decision is needed. Here it names the tool `Bash` and carries a hint.

**Step 4: answer.** The device can send one of two lines, where `"once"` approves the tool call and `"deny"` rejects it:

```json
{"cmd":"permission","id":"req_abc123","decision":"once"}
{"cmd":"permission","id":"req_abc123","decision":"deny"}
```

The `id` has to equal `prompt.id` exactly. The device ends the line with `\n` and sends the bytes; if the notification fragments at the MTU (packet size) boundary, the desktop reassembles it. The desktop then forwards the decision to the session manager.